**When `PostToolUse` hooks miss a command's output**

A `PostToolUse` hook could fail to see what a long Code tab command produced once third-party deployments got Claude Desktop v19.39161.1 on December 17, 2026. Where a hook or plugin read results, a command might shift to the background after one minute. The remedy turned off background work entirely: a value of `1` for `CLAUDE_CODE_DISABLE_BACKGROUND_TASKS`, placed under `env` in Claude Code's managed settings. With no earlier managed setting, preserving Desktop's policy also took `parentSettingsBehavior` set to `"merge"`. Windows deployments with WSL sessions additionally needed machine policy to hold `disableWslSessions` as `false`.